**Letting an agent read code while leaving nothing behind**

For a Claude Code or Agent SDK agent that should study code without altering it, mount the code into its Docker container read-only with `-v /path/to/code:/workspace:ro`. Keep sensitive host directories, including `~/.config`, `~/.aws`, and `~/.ssh`, out of the mounts. If the agent needs scratch space that disappears once the container stops, `--tmpfs /tmp:...` supplies it. To ensure no change persists on the root filesystem, make that filesystem immutable with `--read-only`.

```bash
docker run -v /path/to/code:/workspace:ro \
  --tmpfs /tmp:rw,noexec,nosuid,size=100m \
  --read-only agent-image
```